The Zoom plugin's guide "Backend Automation with Server-to-Server OAuth" begins its implementation by configuring an app in the Zoom Marketplace. The developer sets the app type to Server-to-Server OAuth and adds the required scopes:

- `meeting:write:admin`
- `user:write:admin`
- `report:read:admin`

The developer then gets three credentials for the app: the Account ID, the Client ID and the Client Secret.